Most of a shipping agency's records live on old in-house systems, with little running in the cloud, and the systems administrator has been asked how that affects plans for AI. The readiness matrix in Anthropic's Enterprise AI Transformation Guide addresses this under data infrastructure, one of eight dimensions scored from 1 to 6. Legacy systems with limited cloud earn 1-2, the "Building foundation" level. Hybrid cloud with basic DevOps earns 3-4, "Growing capability." A cloud-native setup with a strong engineering team earns 5-6, "Transformation ready." The agency fits the first description, so the administrator reports a 1 or a 2. He can also show management what the matrix places one level up: a hybrid cloud and basic DevOps. The guide advises making this evaluation honestly before the first few pilots.